A night-shift support agent complains that a triage button gives the same kind of alert whether it found five emergencies or none. The developer who owns it wants the alert to reflect the result.

In the email-agent demo (anthropics/claude-agent-sdk-demos), such buttons are actions, and their TypeScript handlers send notifications with `context.notify(message, { type, priority })`. The example action that labels urgent customer support emails picks both options from what it found. With at least one urgent email it sends `type: "warning"` and `priority: "high"`. With none it sends `type: "info"` and `priority: "normal"`:

```typescript
context.notify(summaryMsg, {
  type: urgentEmails.length > 0 ? "warning" : "info",
  priority: urgentEmails.length > 0 ? "high" : "normal"
});
```

Here `summaryMsg` reports how many emails were labeled and how many came from VIP customers, or reads "No urgent support emails found".